A label such as `Claude Sonnet 4.x` tells a person which family of models a rate-limit entry covers. That label is meant only for display, and it may change over time, whereas the group's opaque `id` is fixed. In the `anthropic_workspace_rate_limits` data source of the Anthropic Terraform provider, the label is the `display_name` attribute of `items.group.model_group`.